**I believe Zoom publishes its own sample code for both webhooks and WebSockets, and that the Zoom plugin's REST API skill links to it. Correct?**

Correct. Among the official Zoom repositories listed by `build-zoom-rest-api-app`, the REST API skill in the partner-built Zoom plugin of anthropics/knowledge-work-plugins, are a webhook sample and a WebSocket sample. The webhook one is `webhook-sample-node.js` (https://github.com/zoom/webhook-sample-node.js), and the WebSocket one is `websocket-js-sample` (https://github.com/zoom/websocket-js-sample). The list also includes the Rivet library, whose repository is `rivet-javascript` (https://github.com/zoom/rivet-javascript). You'll find all three under github.com/zoom.